**What is this "Code Review" thing in Claude Code? Is it just another linter?**

Code Review is a Claude Code feature that Anthropic introduced on March 9, 2026, and it works through AI agents. It dispatches a team of agents on every pull request (PR), the proposed change a developer submits for merging. Those agents find bugs, verify them and rank them before the code reaches production. Anthropic describes the feature as "built for depth, not speed": its purpose is to catch the bugs that a quick skim of a change would miss.